# The exception family of the Anthropic Java SDK

Failures in the Anthropic Java SDK, the Java library for the Claude API, are organized in two levels. At the top is `AnthropicException`: whenever a request fails, the SDK throws one of its subclasses. One level down is `AnthropicServiceException`, the shared parent of every exception that stands for an error response from the API.

The difference is whether the API answered. When it answered with an error, the exception extends `AnthropicServiceException`, so a single catch clause covers all such responses. A connection failure throws too, and the wider `AnthropicException` is the class that catches it.

All of these exceptions are unchecked. The compiler doesn't demand a `try` block or a `throws` clause for them, so handling has to be added deliberately.

An error response carries headers, and `AnthropicServiceException` exposes them through `headers()`. Calling `values(...)` on the result returns that header's values as a list.

```java
try {
    HttpResponseFor<Message> message =
        client.messages().withRawResponse().create(params);
    Optional<String> requestId = message.requestId();
    System.out.println("request-id: " + requestId.orElse("none"));
} catch (AnthropicServiceException e) {
    System.out.println("retry-after: " + e.headers().values("retry-after"));
} catch (AnthropicException e) {
    System.out.println("Request failed: " + e);
}
```

The body of the `try` shows a related technique. Inserting `withRawResponse()` before `create(params)` produces a raw response, an `HttpResponseFor<Message>` (from `com.anthropic.core.http`) instead of a plain `Message`. Its `requestId()` method reads the `request-id` response header and returns an `Optional<String>`. That value is the ID to include when reporting a request to Anthropic.